Up to a minute can pass between the moment OpenTelemetry export starts covering a Claude workspace and the arrival of that workspace's spans. If nothing shows up after the wait, confirm two things about your destination, the record that points the Claude API at your OTLP endpoint: that it's enabled, and that it covers the workspace sending the requests. Also check the requests themselves, because one whose `traceparent` header has the sampled flag off yields no API span.